A research software engineer inherits a simulation package whose tests nearly all reach into its private modules. If she ports it, almost nothing will be left to show that the new version behaves like the old one.

Anthropic's Claude Code Migration Kit plans for this. Its feasibility prompt, `prompts/00-feasibility.md`, says a migration needs a judge that runs against both old and new code through the public surface. If too few tests survive to be that judge, the verdict must name "build the judge first" as a pre-Step-1 task. That task is run with `prompts/00b-judge-setup.md`, between the feasibility gate and Step 1 of the kit's six-step process.

The verdict must also sketch the parity scenarios to check against the old code. Those scenarios become the seed for the judge-setup prompt.